The Code with Claude Code of Conduct for the 2026 conference allows reports to be made personally or anonymously. Staff can be reached in person at the registration desk at the main entrance or by email at codewithclaude@regsvc.com. A witness who feels comfortable doing so may tell the person that the behavior is inappropriate and ask them to stop. If it continues, or if the witness is uncomfortable speaking directly, they should contact staff as soon as possible, and a staff member will immediately address the issue.